When a request using Claude's Skills produces an API error, start by confirming that `anthropic.__version__` is `2.0.0` or later. Next verify that the beta headers go with each request, and make sure the code_execution tool is part of it. Then check the response structure with `print(response)` and search `response.stop_reason` for error details. Per-request beta headers look like this:

```python
response = client.beta.messages.create(
    betas=["code-execution-2025-08-25", "files-api-2025-04-14", "skills-2025-10-02"],
    ...
)
```

These debugging steps come from the Skills Cookbook's skills/CLAUDE.md in claude-cookbooks.